A coordinator at a dental practice needs to change a dozen charts on the front-office dashboard after the practice renames one of its services. Editing each one separately is tedious, and she also wants one new chart added.

The CorralData connector for Claude handles widgets, which its marketplace listing names alongside boards and datasets as things Claude can read and write. It has five widget tools:

```
list_widgets
get_widget
create_widget
update_widget
bulk_update_widgets
```

The names map onto her job. `list_widgets` and `get_widget` are for finding and reading widgets, `create_widget` adds one, and `update_widget` changes one. `bulk_update_widgets` is the tool named for updating many together, which fits her dozen edits. With CorralData added to Claude from the marketplace, she describes the changes in natural language via AskCorral.